A 3D-printing shop's process supervisor asks programs to stop and then forces them down ten seconds later. Each time the print-settings agent is restarted this way, its most recent calibration notes vanish.

For a self-hosted Claude Managed Agents worker with memory stores, a graceful stop has two parts. First, the application must map SIGTERM and SIGINT to cancellation, because `EnvironmentWorker` (Python, TypeScript or Go SDK) installs no signal handlers of its own. In Python, the handler cancels the task running `run()` or `handle_item()`. Second, send SIGTERM and allow at least 30 s before any hard kill, so the shop's ten-second window has to grow.

A cancelled worker still uploads changed files and removes its directories under `/mnt/memory/`, while a killed one does neither and loses unsynced edits. These stores are not available on Claude Platform on AWS or Claude Models on Google Cloud (Anthropic managed).